**Q: Before I block out an afternoon for the Claude Cookbook tutorial on generating SQL from plain English, what does it go through, and in what order?**

The Claude Cookbook guide "Text to SQL with Claude" (published September 23, 2024) builds its system in stages. After an introduction, the order is:

1. Setup, including a test SQLite database that is used throughout.
2. Creating a basic Text to SQL prompt.
3. Improving the prompt with examples.
4. Using chain-of-thought prompting.
5. Implementing RAG (Retrieval Augmented Generation) for complex database schemas.
6. Implementing query self-improvement, where Claude's outputs are iterated on.
7. Evaluations.

A closing part on further exploration and next steps follows. The three prompting stages come before RAG and self-improvement, and evaluations come last among the building stages.